**Our shop's habit with conflicting values is to go with the stricter one, or whichever document looks more official. Does Claude follow a tiebreak rule like that in the Claude for Manufacturing intake skill?**

No. The `customer-inquiry-intake` skill in Anthropic's Claude for Manufacturing plugin instructs Claude: "Never silently pick one." It rules out three tiebreakers by name, which are the later value, the stricter value, and the value in the more official-looking document. Claude is told to record the conflict in the ambiguous register, the list for fields where two sources disagree, with every value and its source. The estimator makes the choice. Downstream, the `quote-build` skill quotes against one value while naming the other explicitly, so the alternative stays visible in the quote even after the estimator has decided.